**Q: Reviewing a teammate's script that copies Claude's Security posture attestation data from the Compliance API into our warehouse. Is there a non-technical step before it runs?**

Yes: the people who attest need to be told first. Attesting means recording, on the claude.ai Security posture page, how the organization stands on a security control, and the Compliance API ties those statements to individuals. Activity Feed activities that a person caused carry a user ID, an email address, an IP address and a user agent. The results endpoint can also return a user ID in `attested_by`.

All of these values are personal data. The rows that the script writes will still be in your warehouse after a person's membership in the organization ends, so inform those people before collection begins.